**Is an empty loop really needed for a background job that streams?**

*My nightly worker streams from the Claude API using the C# SDK, but nothing watches the output live. Right now I have an `await foreach` with an almost empty body, just to reach the end. It feels wrong. Is there a shorter way?*

There is. When the final `Message` is all you need and you handle no individual events, call `.Aggregate()` on the stream and await it:

```csharp
var message = await client.Messages.CreateStreaming(parameters).Aggregate();
```

Here `parameters` is your `MessageCreateParams`. The SDK builds the `Message` with its content, tool inputs, stop reason and usage. Remove the loop when you add this line, because each pass over a stream sends a new request and keeping both would call the API twice.